**Forgetting the opt-in on an effort change**

If a Claude request puts `output_config` on a `system` message but omits the beta opt-in, the API answers with a 400. With the system message at index 2 of `messages`, the text reads `messages.2.output_config: Extra inputs are not permitted`. The missing piece is `mid-conversation-output-config-2026-07-01`, which enables per-message effort. It is sent as a beta header, except on the Amazon Bedrock InvokeModel API (`bedrock-runtime`), which expects it in the body's `anthropic_beta` array.